**How to export a session list over plain HTTP in Claude Managed Agents**

Suppose a nightly script has no SDK available and must read every session in Claude Managed Agents (beta). `GET /v1/sessions` follows the `page` / `next_page` scheme that most Managed Agents list endpoints use.

**1. Ask for the first page.** Set `limit` to cap the number of items per page, and leave `page` out.

```http
GET /v1/sessions?limit=50
x-api-key: <key>
anthropic-version: 2026-10-21
anthropic-beta: managed-agents-2026-04-01
```

**2. Follow the cursor.** A cursor is an opaque marker that the API returns with a response. Copy the value of `next_page` into the `page` query parameter unchanged.

```http
GET /v1/sessions?limit=50&page=<next_page value>
```

**3. Stop at `null`.** When `next_page` comes back as `null`, no more results remain and the loop ends.

**4. Hold the sort direction steady.** If you reuse this loop on an endpoint that supports sorting, `order` accepts `asc` or `desc`. Each cursor encodes the `order` of the request that produced it, so sending it with the other direction returns 400. Filters and `limit` may change from one request to the next.

**5. Pace the loop.** Listing is not a create operation, so each request falls in the "all other operations" group for Agents, Sessions and Vaults, which allows 600 requests per minute for the whole organization. Create operations on those resources have their own limit of 300 per minute.

**6. Handle a 429 yourself.** Past the limit, the API answers HTTP `429` with a `rate_limit_error` and a `retry-after` header. The header holds the number of seconds to wait before you try again. The Anthropic SDK reads it and retries automatically, but a plain HTTP script has to do the waiting and resending on its own.